At a game studio that keeps its source in Perforce, lead programmer Oluwaseun worries that Claude Code could change files nobody has opened for editing, leaving modifications that Perforce never records. His stopgap has been reminding Claude in every prompt.

Claude Code offers Perforce-aware write protection, enabled by setting `CLAUDE_CODE_PERFORCE_MODE` to `1`:

```bash
export CLAUDE_CODE_PERFORCE_MODE=1
claude
```

Perforce clears the owner-write bit, the permission that lets a file's owner modify it, on synced files until `p4 edit` opens them. With the variable set, the Edit, Write, and NotebookEdit tools fail with a `p4 edit <file>` hint if the target file lacks that bit. This prevents Claude Code from bypassing Perforce change tracking. Once `p4 edit` has opened the file, it no longer lacks the bit that triggers the failure.